Cache write billing in Claude prompt caching applies only to the delta, the portion of the prompt beyond the highest cache hit. Content up to that hit is read from the cache and is not charged again as a write. This rule explains what a steady multi-turn loop on the Claude API should look like: every request reads the history accumulated so far, shown in `cache_read_input_tokens`, and writes only what the last turn added, shown in `cache_creation_input_tokens`.